Ten days after a trial run of the re:Invent 2025 long-horizon coding agent demo, a researcher goes looking for the agent's logs. He has two questions: how the log location got its name, and how long entries are kept.

Both answers are CDK context variables, the deploy-time settings of the stack in the archived anthropics/riv2025-long-horizon-coding-agent-demo repository. `agentRuntimeId` is used for log group naming, and its default is only a placeholder, `YOUR_AGENT_RUNTIME_ID`. The CloudWatch log group follows the pattern `/aws/bedrock-agentcore/runtimes/<YOUR_RUNTIME_ID>-DEFAULT`. `logRetentionDays` sets CloudWatch retention and defaults to `7`, a window that his ten-day gap exceeds.

Context variables are overridden with `cdk deploy -c key=value`. The Developer Onboarding Guide warns that a direct `cdk deploy` without context variables creates a new VPC and attaches policies to the wrong role, and says to always use `make deploy-infra`.